Before claude.ai removes a plugin marketplace, it shows which Claude plugins will be uninstalled along with it. That list appears in the **Remove marketplace?** dialog, where you confirm by selecting **Remove**. To reach the dialog, start on the plugins page (claude.ai/customize/plugins) and choose **Add**, followed by **Manage marketplaces**. Then find the marketplace, open the menu next to it, and pick **Remove**. If the menu reads **Managed by your administrator**, removal isn't available to you.